To show how threat actors are weaponizing AI, Anthropic took one year of cyberattacks that were enabled by AI and had happened in the real world, and placed them on the MITRE ATT&CK framework. The resulting analysis appeared on June 3, 2026, and Anthropic presented it as insights from the LLM ATT&CK Navigator.